When a skill, custom command, or saved workflow you wrote fails to load in Claude Code and a notice at startup tells you to rename or edit it, check what you called it. Outside a plugin, Claude Code refuses to load items whose names are set aside for skills synced from your claude.ai account. The notice points only to the first offending item. The names to avoid are `anthropic-skills` itself and anything starting with `anthropic-skills:`.